SEP-2577 (created 2026-04-14), which deprecated Roots, Sampling and Logging in the Model Context Protocol (MCP), defined support on a per-version basis. Each MCP specification version that includes the three features was to support them for one year counted from that version's own release date. The rule relied on a one-year-per-version support policy that was proposed in a separate SEP and not in SEP-2577 itself.